**Q: After one fallback, the later responses in my conversation show no handover. So the original model is answering again, right?**

Not necessarily. In the beta Swift package `ClaudeForFoundationModels`, once a declined request has gone to a fallback model, the API serves the conversation's next requests straight from that fallback model for about an hour. Those responses have no handover, the record of one model passing an answer to another. To see which model served a response, read `claudeModelID` on its entry in the `LanguageModelSession` transcript:

```swift
for case .response(let entry) in session.transcript {
  print(entry.claudeModelID)
}
```

For token counts, `session.usage` includes the tokens of the model that served each response, not the tokens of a declined attempt.